`browser` is one of the values of `inferenceFoundryAuthFlow` in Claude Desktop on 3P, and it runs Entra ID sign-in to Microsoft Foundry in the system browser. The Entra ID app registration needs `http://127.0.0.1/callback` registered under **Mobile and desktop applications**. This flow works with **Allow public client flows** disabled, and Conditional Access policies that block device-code sign-in do not affect it.